# How to find the pricing that applies to your Claude Managed Agents deployment

Claude Managed Agents runs agents in stateful, interactive sessions. Its billing has two dimensions: the tokens that a session consumes and the session's runtime. How those charges reach you depends on where the agent runs, so identify the deployment before estimating.

1. **List both dimensions.** An estimate that counts tokens alone misses the runtime charge, and one that counts runtime alone misses the tokens.

2. **Check for Claude Platform on AWS.** There, session token charges and runtime charges are converted to Claude Consumption Units, the units in which that platform bills them. The conversion uses the standard rate.

3. **Check for Claude Models on Google Cloud (Anthropic managed).** This offering also bills usage in Claude Consumption Units.

4. **Check for Amazon Bedrock.** AWS bills Claude Managed Agents usage on Bedrock, and the Managed Agents rates that Anthropic lists do not apply. Keep Bedrock separate from Claude Platform on AWS in your estimate, because the two follow different billing rules.

5. **Check for self-hosting.** For self-hosted Claude Managed Agents, ask your Anthropic account team for pricing.

| Deployment | How pricing is handled |
| --- | --- |
| Claude Platform on AWS | Token and runtime charges convert to Claude Consumption Units |
| Claude Models on Google Cloud (Anthropic managed) | Usage billed in Claude Consumption Units |
| Amazon Bedrock | Billed by AWS, outside Anthropic's listed rates |
| Self-hosted | Pricing from your Anthropic account team |